The Dockerfile of the archived riv2025-long-horizon-coding-agent-demo repository pins Python 3.12 in its base image, and the `match` statement in `src/security.py` requires Python 3.10+. ARM64 is mandatory because AWS Bedrock AgentCore runs on Graviton, and the Dockerfile detects the architecture when downloading AWS CLI v2. It installs Node.js with apt, which yields an old version from the Debian repos. The project's `frontend-scaffold-template` uses features compatible with Node 18+.